An engineering manager oversees four teams that share one set of coding standards, yet each team applies them a little differently. He is looking for a way to get the same rules in front of every developer, both when code is written and when it is reviewed.

The Qodo plugin for Claude Code covers both moments by connecting to Qodo's AI-powered code quality platform. Before code is written or refactored, it retrieves the relevant coding rules. After a pull request (PR) has been reviewed, it lets the developer resolve the review feedback without leaving the agent session. According to its marketplace listing, the plugin enforces an organization's coding standards consistently across the entire development lifecycle. His developers would run /qodo-get-rules for the first step and /qodo-pr-resolver for the second.